A perfume maker moved from Google Cloud to AWS and carried over a script that links its bucket to the Claude workspace for a formulation-notes assistant. The script's habit of following the message and resending no longer gets past one failure.

That failure is a 400 error from the Admin API attach request for External Storage, the customer-owned storage of Enterprise Frontier Safeguards (in beta). It refuses the bucket in `transcripts_storage`: `error.details.error_code` is `storage_verification_failed`, and `error.details.failed_checks` holds one object whose `check` is `transcripts_support`.

Handling differs by bucket type. On Google Cloud Storage, doing what the object's `message` says and sending the request again is correct. On Amazon S3, sending it again doesn't help, and the `message` gives the reason. The migrated script should stop on this check and show the developer that `message`.